Before trimming an agent's network permissions, a site reliability engineer at an online retailer wants trustworthy evidence of which ones it really used. She also wants to see what it tried and was refused.

The openshell-policy reference in anthropics/claude-quickstarts, which runs Claude Managed Agents tools in NVIDIA OpenShell sandboxes, gathers both with `agentpolicy collect-audit`, its audit collector. The collector runs on the sandbox host and follows every worker sandbox's stream of network decisions from the OpenShell gateway.

It keeps the allowed decisions that the sandbox's policy explains, and those count as evidence of use. Denied decisions are kept too, but apart, as a record. Because the collector reads the stream from outside the sandbox and drops lines the policy does not explain, it holds against an agent that forges evidence to keep or spread a rule. Real use of a held rule still counts.